**Accepted values of `workspace_role`**

`workspace_role`, the body parameter of the Claude API's Update Workspace Member endpoint, holds the new workspace role for a user and accepts five string values:

- `"workspace_admin"`
- `"workspace_billing"`
- `"workspace_developer"`
- `"workspace_restricted_developer"`
- `"workspace_user"`

One of these values goes in the body of a request to `POST /v1/organizations/workspaces/{workspace_id}/members/{user_id}`, and the parameter's type is `WorkspaceRole`.